**Our team connects an SSE-based MCP server to Claude.ai. My understanding is that it won't just stop working, but it could get worse over time. Have I got that right?**

Yes, that matches Anthropic's draft deprecation announcement, `drafts/announcement-sse-deprecation.md` in the GitHub repository anthropics/claude-ai-mcp. It says MCP (Model Context Protocol) servers that use SSE (Server-Sent Events) will continue to work, but that they may experience reduced functionality over time. Two effects are named as included in that: reduced session persistence and more frequent re-initialization. The wording is "may", so these are stated as possibilities. The draft places this in the context of Claude.ai's MCP integration optimizing for Streamable HTTP as the primary transport. The document is marked "Draft - needs comms review".